A technical writer named Hye-jin keeps a bookmark to the specification of an optional Model Context Protocol (MCP) add-on, under `specification/beta/` in its repository. One morning the file is no longer there, shortly after the release of a protocol revision that took the feature into the main protocol.

The place to look is `specification/archived/`. Official MCP extensions, which are optional additions to the protocol, live in repositories with the `ext-` prefix, where the directory shows the stage: `specification/experimental/`, `specification/beta/` or `specification/stable/`. When a Standards Track SEP (a formal specification proposal) promotes an extension into the core specification in protocol revision R, the extension's specification moves to `specification/archived/` once R is released. Hye-jin still has reason to link to the archived text, because the extension's final revision continues to apply to protocol revisions earlier than R, while requests that declare R or later get the feature as core behavior.